**A conversation at the whiteboard: telling a Claude Opus 5.6 agent that priorities changed**

*Nia:* Our research agent on the Claude API is mid-task, and the scheduler wants it to switch to the second report. How do I pass that along and keep the prompt cache?

*Tomas:* Append `{"role": "system", "content": "..."}` to `messages[]`. It's called a mid-conversation system message. It comes after the history, so the cached prefix doesn't change. Claude Opus 5.6 supports it with no beta header, but confirm our platform does too.

*Nia:* I was going to tuck the note into the user turn as a `<system-reminder>` block.

*Tomas:* Caching would behave identically. The trouble is that the agent reads web pages and documents, and anything that can write to user-visible input can fake text in user or tool content. The `system` role is an operator channel that can't be spoofed, so it's the safe choice against prompt injection.

*Nia:* Can it go anywhere in the array?

*Tomas:* No. Never as `messages[0]`, because the opening prompt lives in top-level `system`. It has to follow a `user` message or an `assistant` message that ends in server-tool use. After it comes either nothing or an `assistant` turn.

*Nia:* Mine would land just after tool results.

*Tomas:* Then say where it came from. Claude Opus 5.6 might ignore a system message that follows tool results unless the message names its origin. Lead our text with a line that does that:

```json
{"role": "system", "content": "This app received the following while you were working. Switch to the second report."}
```